**Q: If MCP webhook deliveries can arrive out of order, isn't it risky to save the cursor from whichever payload lands? I worry about skipping an event that is still being retried.**

Saving it is safe. In webhook mode of the MCP Events extension (SEP-3415, created 2026-10-05), the server POSTs signed events to your callback URL, and arrival order is best-effort because each event is retried independently. The cursor, an opaque string that marks your position for resuming, is designed for this.

Each payload carries a safe-watermark cursor, which makes it safe to persist regardless of the order in which deliveries arrive. The `events/subscribe` refresh response carries the same watermark, which is never ahead of unacknowledged events. If the event type does not support replay and `cursor` is `null`, the client MUST NOT persist or replay from it.